A platform administrator, Sofia, is rolling out the Model Context Protocol (MCP) inside her company. She wonders whether topics like hers have ever had a dedicated place for comparing notes in the MCP community.

SEP-1302, an MCP proposal created on 2025-08-05, listed examples of Interest Groups, the discussion groups that collect problems around an MCP sub-topic. It paired each with its Discord channel at the time:

- Security in MCP: #security
- Auth in MCP: #auth
- Using MCP in an internal enterprise setting: #enterprise-wg
- Tooling and practices for hosting MCP servers: #hosting-wg
- Tooling and practices for implementing MCP clients: #client-implementors

Sofia's topic matches the internal enterprise example. Although #enterprise-wg and #hosting-wg ended in "wg", both were given as Interest Group examples. The channel names were those current when the proposal was written.